A Windows user who has not installed Git Bash can still run Claude Code, provided the version is 2.1.120 or later. In that situation PowerShell serves as the shell tool, the tool through which Claude Code executes commands. The PowerShell fallback applies when Git Bash is missing. The change in release 2.1.120 means Git for Windows (Git Bash) is no longer required.